A retailer's internal dashboard needs a daily sales report from Claude in an exact XML layout that starts at the first tag. The developer wants to control both the overall shape and the opening.

Two Claude API prompting techniques combine for this. First, place the full template in the `User` turn, with placeholder values (shortened here):

```xml
<report>
    <summary>
        <metric name="total_revenue">$0.00</metric>
    </summary>
    <top_products>...</top_products>
    <regional_performance>...</regional_performance>
    <action_items>...</action_items>
</report>
```

Second, prefill the response, meaning write the start of the `Assistant` turn, using the template's own opening:

```xml
<report>
    <summary>
        <metric name=
```

The template defines the whole structure, and the prefill bypasses Claude's friendly preamble and enforces that structure.

The prefill step is not supported on Claude 4.6 and later models or on Claude Mythos Preview. There, use system prompt instructions, or structured outputs on models that support it.